EULER for Partner Managers, a Claude marketplace plugin for partner-relationship managers, includes four skills. They are `generate-qbr`, `partner-briefing`, `pending-approvals-triage` and `portfolio-pulse`. In that order, they produce a Quarterly Business Review document for a specific partner, a pre-meeting briefing about a specific partner, a worklist of items awaiting a customer admin's approval, and a one-screen pulse of a customer's entire partner portfolio.